With self-managed sandboxed execution, Claude sees the same setup as in client-side direct execution: a code execution tool plus a description of the functions it can call. What changes is where the code runs, namely a sandboxed container with security restrictions, for example no network egress. Tools that depend on external resources need extra work, since you must provide a protocol for running those tool calls outside the sandbox. It is one way to implement programmatic tool calling, where Claude calls tools from code, on your own infrastructure.